Memory tool support for Claude is identical everywhere it is offered: the Messages API, status Available, all models. The tool lets Claude keep files that persist across conversations, and seven platforms carry it:

1. Claude API
2. Amazon Bedrock
3. Amazon Bedrock (bedrock-runtime)
4. Claude Platform on AWS
5. Claude Models on Google Cloud (Anthropic managed)
6. Claude Models on Google Cloud (Google managed)
7. Microsoft Foundry